A regional insurance company runs Claude Enterprise for its claims staff. An internal tools developer gets two requests in one week: the security team wants a say over prompts as employees send them, and the legal team wants to pull records of past conversations. She wonders whether these call for different products or plans.

Two features cover the requests, and both are aimed at the same audience: security, legal, and compliance teams at Claude Enterprise organizations. Inference hooks send governed prompts (the inference requests behind a user's conversation or session) to an AI security server, an HTTPS service run by the organization or its security vendor, which returns an allow or deny verdict. The Compliance API retrieves records such as chats and activity for audit and export. She points the security team to Inference hooks and the legal team to the Compliance API.